If Claude Code on Claude Platform on AWS ignores the AWS credentials in the environment, a workspace API key may be set, because such a key outranks SigV4 authentication. The key travels as `x-api-key`, and it has to be one created in the AWS Console at **Claude Platform on AWS → API keys**; a key issued by a separate Claude Console organization won't work. Claude Code reads it from `ANTHROPIC_AWS_API_KEY`:

```bash
export ANTHROPIC_AWS_API_KEY=your-workspace-api-key
```